Kwame runs Claude Code with as few prompts as possible and was surprised when it stopped to ask him before completing a login to an outside service he had connected. He assumed bypass mode meant no confirmations at all.

Claude Code 2.1.323 made this one step an exception. MCP servers are external tool servers, and some need a sign-in. The tool Claude uses to finish that sign-in now asks the user to confirm, and it does so even in bypass and auto modes.

Some setups have nobody to ask, such as `dontAsk` mode. For those, the changelog's instruction is to use the slash command instead:

```
/mcp
```

When Kwame runs in `dontAsk` mode, he completes the server sign-in through `/mcp` himself.